For its staging environment, a plant-maintenance scheduling agent should fail loudly the moment code rewrites an earlier turn, instead of quietly losing Claude's reasoning. On Claude API models with preserved thinking, such as Claude Fable 5.2, `error` mode does that. The request carries the beta header and sets the behavior:

```http
POST /v1/messages
anthropic-beta: thinking-binding-controls-2026-08-01

{"model": "<the target model>", "max_tokens": 4096,
 "thinking": {"type": "adaptive", "block_binding": {"prefix_mismatch_behavior": "error"}},
 "messages": [ ...history with thinking blocks replayed verbatim... ]}
```

When a replayed `thinking` block no longer matches the content before it, the API returns a 400 such as:

```text
messages.7.content.0: Invalid `signature` in `thinking` block. The block is bound to a different conversation. Remove the block, or set `thinking.block_binding.prefix_mismatch_behavior` to "drop_block".
```

The leading path identifies the failing block. The text offers two ways forward: removing the block, or switching the field to `"drop_block"`.